A founder building warehouse inventory software has to show sales and operations leaders the new scanning feature next week, and she has started on a slide deck. The stakeholder-update skill in Anthropic's product-management plugin would steer her toward the feature itself: demo the real product whenever possible, because "Slides are not demos."

The skill calls this meeting a stakeholder review or demo, held to show progress, gather feedback and build alignment. Its format has five steps. Context reminds stakeholders of the goal and what they saw last time. Demo shows what was built, using the real product. Metrics shares any early data or feedback. Feedback is structured time for questions and input. Next steps covers what is coming next and when the next review will be.